**Side by side: the shortest and longest Opus paths to Claude Opus 5.6**

Two teams at one company plan to move Messages API code to Claude Opus 5.6. The search team is on Claude Opus 5.5. The archive team runs an Opus model released before Claude Opus 4.1, so it works from the Claude Opus 4.1 changes and checklist, which also serve older Opus models.

| | Search team (Claude Opus 5.5) | Archive team (treated as Claude Opus 4.1) |
| --- | --- | --- |
| Price | Unchanged | Lower per token than Claude Opus 4.1, though identical text can take more tokens |
| Thinking | Current settings carry over | Always on, and thinking budgets are rejected |
| Other request edits | Tool choice settings carry over | Remove sampling parameters and prefill |

For the search team, two checks come first: the model's data retention requirement, and whether any code edits earlier turns. The second matters because earlier turns must stay unchanged when thinking blocks are sent back.

The archive team has deletions to make. Sampling parameters are `temperature`, `top_p` and `top_k`, and prefill means ending `messages` with a prefilled assistant turn. Claude Opus 5.6 rejects both, as well as thinking budgets. A migration from Claude Opus 4.5 faces the same three removals, and one from Claude Opus 4.6 faces the budget and sampling removals.

Its cost estimate also needs care. Against Claude Opus 4.6, 4.5 and 4.1, the per-token price of Claude Opus 5.6 is lower but token counts can rise, so multiplying old counts by new prices may understate the bill.